**Q: `chatSessionRetentionDays` is set, Unified Claude is on, and old conversations started from the home screen never get deleted. Should I swap it for a different key?**

Add a key rather than swapping. In Claude Desktop on third-party (3P) with Unified Claude on, a conversation started from the home screen is a task on devices that can run tasks, and `taskSessionRetentionDays` covers it along with users' other tasks. While `taskSessionRetentionDays` is unset, neither key deletes a home-screen conversation that is a task, even with `chatSessionRetentionDays` set.

Keep `chatSessionRetentionDays`, because it still covers Chat conversations, and set `taskSessionRetentionDays` as well, to a number of days from 1 to 3650. On a Claude apps gateway, and before Claude Desktop 19.28495.0, that key is named `coworkSessionRetentionDays`.